**Q: How do we know we're ready to take on bigger agent projects?**

Anthropic's "Building AI agents for startups" (November 2025) describes the stage at which a startup is ready to pursue larger challenges. Your AI agents are handling real work across different parts of the business. You have built and refined core capabilities that multiple people use regularly, which proves that agents can deliver meaningful wins. And your technical team has gained real experience, including practical lessons from getting agents up and running. When those things are true, the article says, it is time for the larger challenges, provided you design for modularity, visible decisions and human involvement from the start.